Claude Tag has a dedicated setting for how Claude acts while a Slack guest is present in a channel. The choice is among `allow`, `channel_only` and `restrict`, and it is taken from the nearest settings level that has set one. That setting is `guest_policy`, which Terraform users can read from each workspace's `settings` through the Anthropic provider's `anthropic_beta_claude_tag_slack_workspaces` data source.